To see whether a change raised quality at the price of more tool calls, a developer tuning a Claude app compares rounds side by side: a cell reading `4.2 (1.4×)` means 1.4 times the round 0 baseline. Such ratios also accompany output tokens and `$/run`. Each row additionally gives the round number, a one-line change description, test and train scores, s/turn and spend, and a closing line states the leader and next step, for example "Best so far: round 1 (test 0.70)." This layout is the status table of the `/claude-api hillclimb` loop.